An aquarium's visitor Q&A bot has a provisioning tool that translates each failure code into a friendly hint. Today the tool asked Anthropic to check a new Amazon S3 bucket, got a 400 back, found no code to translate, and displayed an empty hint box.

The request was an activate call on an External Storage, which is the Admin API's record of a bucket used for customer-owned storage in Enterprise Frontier Safeguards (EFS, in beta). A 400 error that lacks `error.details.error_code` is how that call responds when Anthropic refuses one of three things: the bucket's AWS account ID, the bucket name, or the region.

The instructions are in the error's `message`, which says what to do. The tool's fix is small: when an activate request returns 400 and `error.details.error_code` is absent, show the `message` text in the hint box.